Which Claude model should power live hints in a language-learning app, where learners expect quick replies but sometimes paste in long reading passages? Noor, the app's only backend developer, has been comparing candidates with a spreadsheet assembled from old blog posts, and she no longer trusts its model names or numbers.

The Claude Models Overview page on Claude Platform holds the four things she is comparing, for all Claude models: current model IDs, context windows, pricing and comparative latency. The model ID is the identifier her requests use, the context window tells her how much text fits, and comparative latency shows how the models rank on speed. The page is at `https://platform.claude.com/docs/en/about-claude/models/overview.md`. Because the URL ends in `.md`, a web fetch tool or `curl` returns it as Markdown, and she can refill her spreadsheet from the current values.